Finding out what a Claude Code Review update changed means comparing new values with old ones, and the Claude Compliance API supplies the old ones in the same record. A missing old value has a meaning. For the environment, model, per-review limit, review level and verification preference, either no configuration existed or nothing was set. For the enabled flag and tips, no configuration existed. For the monthly repository limit, no default was set. These values sit in `claude_code_review_config_updated` as `previous_environment_id`, `previous_model`, `previous_per_review_limit_usd`, `previous_review_level`, `previous_verification_enabled`, `previous_enabled`, `previous_show_tips` and `previous_repo_monthly_limit_usd_cents`.